`/legal-clinic:draft`, in Anthropic's claude-for-legal repository, states its own limits. It does not produce final work product, guess at missing facts, file documents, or decide strategy and legal theory. It follows the most common approach for the document type and leaves the student to decide whether that approach is right for the client. Nor does it replace jurisdiction-specific research: it applies the local rules that were ingested and flags places where rules weren't ingested or might have changed.